Finding out which tables a warehouse holds, what their columns look like, how large they are and how many rows they contain takes four kinds of query. Anthropic supplies a pattern for each in its knowledge-work-plugins repository on GitHub. The table listing, column details and table size queries use PostgreSQL syntax, while the row count is a general per-table pattern. They apply when Claude is connected to a data warehouse, and they appear in `/explore-data`, the dataset profiling skill of the Data Analyst plugin.